Tracking how much Zoom meetings are used and who takes part in them, then turning those figures into analytics for billing, compliance or business intelligence, is a job for Zoom's reporting APIs. The primary skill for this work is zoom-rest-api. Guidance on it ships with the partner-built Zoom plugin for Claude, found in the anthropics/knowledge-work-plugins repository on GitHub. Inside that plugin's general skill, the relevant use case is titled "Usage Reporting & Analytics".